**All I added was `hold_key`, no typing at all, and now my Claude computer toolset won't instantiate. Why?**

Implementing any one of `type`, `key`, or `hold_key` is enough. In the Claude Python and TypeScript SDKs, the constructor of the beta class `BetaAbstractComputerToolset20260801` then raises a configuration error unless you do one of two things: pass a `confirm` callable, or turn those tools off with `configs`. A class that overrides `execute` counts as implementing all three, even with no keyboard methods of its own.

In Python, with `MyDesktop` as your subclass, `display` as your desktop wrapper, and `ask_user()` as your function that asks a person, the first fix is:

```python
desktop = MyDesktop(
    display,
    confirm=lambda context: ask_user(f'Allow the "{context.member}" tool?'),
)
```